`ai-readiness`, a private-equity skill in Anthropic's anthropics/financial-services repository, is meant for three occasions: quarterly portfolio reviews, annual planning, and deciding which companies get AI investment first. Its description lists the phrases that trigger it, which are "AI readiness", "AI opportunity scan", "where should we deploy AI", "AI across the portfolio", "AI quick wins" and "which portcos are ready for AI". In the last of these, "portcos" is short for portfolio companies.